A developer who wants a personal finance chat app without hosting an agent loop can leave the loop and its container to Anthropic and let CopilotKit draw the conversation, with each answer streaming in token by token. That arrangement is implemented in "Finance assistant: Claude Managed Agents × CopilotKit", the quickstart found under `managed-agents/copilot-kit-ag-ui` in the anthropics/claude-quickstarts repository, where the assistant is a Claude Managed Agent.